When the expected answers in an eval were generated by a model, scoring by similarity to them gives credit for resembling that model, whether or not the answer is correct. Two remedies apply. One is to get a person to verify a sample of those references before relying on them. The other is to move away from reference similarity and grade with a rubric or a pairwise judge.